Yuki administers an agent that fetches supplier catalogs from the web and uploads order sheets. For tidiness she put everything in one shared folder: downloads land there, uploads come from there, and the agent's script-running tool reads it too.

With the Anthropic Python SDK's browser toolset (`browser_toolset_20260801`), that folder should be split. The driver, the class that controls the browser, should be pointed at one dedicated download directory that lies outside every upload root (a directory that `file_upload` may take files from) and out of reach of the model's other tools. Downloaded files come from web pages and count as untrusted.

```py
BetaLocalFilePolicy(upload_roots=["/task/uploads"], download_dir="/task/downloads")
```

Yuki configures her driver to save into `/task/downloads` and removes that directory from the script tool's view. The driver setting is what decides where files land: `download_dir` on `BetaLocalFilePolicy` does not move downloads.